Mei is a civil engineer returning to work after a career break. Her to-do list is long: find openings, remember where she has applied, refresh her resume and LinkedIn profile, and prepare for interviews without losing the good answers she comes up with.

According to its listing in the Claude marketplace, the free Recruiter BFF plugin (RBFF) covers each item. It finds fresh roles, tracks applications, and helps with a job seeker's resume and LinkedIn. Once the person lands an interview, RBFF builds an interview guide from their own background. It also has a story bank, which keeps the person's best answers. The listing says all of this lives in plain files that the user owns.